Marisol runs a three-van landscaping company and does the bookkeeping, the sales calls, the flyers and the hiring herself, usually after dinner. She wants one helper that covers all of it instead of a separate tool for each job.

Anthropic's Small Business plugin, titled "Small Business — Your AI Business Assistant," is built for that spread of work. A plugin is a bundle that equips Claude for a particular job function. This one gives Claude 44 skills for helping run a small business, spanning finance, sales, marketing, operations and hiring. It also includes a router that understands plain English, so Marisol can describe a problem and have it matched to a skill. Anthropic hosts the plugin in the GitHub repository anthropics/knowledge-work-plugins, in the small-business folder.